**Q: Can I give a scheduled job the ability to regenerate webhook signing secrets on Claude Platform on AWS, without letting it edit or delete the webhooks?**

Yes, because regeneration has a dedicated IAM action. `RotateWebhookSecret` authorizes `POST /v1/webhooks/{id}/regenerate_signing_secret`, and it is independent of `UpdateWebhook`, which authorizes `POST /v1/webhooks/{id}`. Allow the first and omit the second.

The remaining Claude Managed Agents webhook actions each cover one route:

- `CreateWebhook`: `POST /v1/webhooks`
- `ListWebhooks`: `GET /v1/webhooks`
- `GetWebhook`: `GET /v1/webhooks/{id}`
- `DeleteWebhook`: `DELETE /v1/webhooks/{id}`

If the job has to discover which webhooks exist before it regenerates their secrets, add `ListWebhooks`:

```text
aws-external-anthropic:ListWebhooks
aws-external-anthropic:RotateWebhookSecret
```